**Q: I just joined a project and won't be writing any code for a while. First I have to learn the repo, then draft a technical spec. Is Claude Code any use this early?**

Both jobs fit the first two lifecycle stages that Claude Code, Anthropic's coding agent, supports. In the Discover stage, it helps you explore a codebase and its history, search documentation, and onboard and learn. That matches your first task of getting familiar with the repository. In the Design stage, Claude Code helps you plan the project, develop tech specs, and define the architecture, which covers the spec you need to draft. All of this work comes before the Build stage, where implementation begins.